**Timeline: backup on Monday, encryption key rotation on Wednesday, restore today. What does the self-hosted Claude Managed Agents server need in its config before I start it?**

It needs both keys, placed in the server's Secret or its `.env` file. Wednesday's key, being the newest, belongs in `CMA_STORE__CREDENTIALS_ENCRYPTION_KEY`. The key that the server had on Monday, when the backup was taken, belongs in `CMA_STORE__CREDENTIALS_ENCRYPTION_KEYS_RETIRING`:

```bash
CMA_STORE__CREDENTIALS_ENCRYPTION_KEY=<newest key>
CMA_STORE__CREDENTIALS_ENCRYPTION_KEYS_RETIRING=<key at backup time>
```

Set both values before starting the old server on the restored database. The two-key setup applies whenever the encryption key was rotated after the backup, on Kubernetes and on Docker Compose alike.